Canvas-design, a skill in Anthropic's anthropics/skills repository, assigns different roles to the two inputs of an artwork. The design philosophy, which Claude writes first as a description of an aesthetic movement, provides the aesthetic language. The topic that Claude deduces from the user's request provides the "soul," described as "the quiet conceptual DNA woven invisibly into form, color, and composition."